**Issuer definition for AWS STS in Claude Workload Identity Federation**

*Filling in the federation issuer for our AWS account. There's a `jwks` field. Do I need to dig up AWS's signing keys myself and supply them?*

You don't. Your account's STS issuer URL exposes a public JWKS (JSON Web Key Set) endpoint, so discovery mode is the right setting. The issuer for the Claude API looks like this:

```json
{
  "name": "aws-sts",
  "issuer_url": "https://<uuid>.tokens.sts.global.api.aws",
  "jwks": { "type": "discovery" }
}
```

Set `issuer_url` to the URL for your own AWS account, shown on **IAM > Account settings** after you enable outbound web identity federation. These values apply whether you enter them in the Claude Console wizard or send them to the Admin API.